**Our dashboard reads `usage.input_tokens` as the total input for each Claude Messages API call, and the number looks too low once prompt caching is involved. What are we missing?**

The total is a sum of three fields in the `usage` object, and `input_tokens` is just one of them:

```
total input = input_tokens
            + cache_creation_input_tokens
            + cache_read_input_tokens
```

`cache_creation_input_tokens` counts the input tokens used to create the cache entry, and `cache_read_input_tokens` counts the input tokens read from the cache. In the beta Messages API both are typed as a number or null, so guard against null before adding.

If you want more detail on cached tokens, `usage.cache_creation` breaks them down by TTL (time to live). That object can be null as well.